`functions[n]` is OpenAI's older way to declare callable functions, and `tools[n].function` is the newer one that OpenAI recommends now that `functions` is deprecated. Claude's OpenAI SDK compatibility layer works with both. Each fully supports `name`, `description` and `parameters`, and each has its `strict` field ignored. On `assistant` messages, the two matching fields, `tool_calls` and `function_call`, are both fully supported.